A pet-care reminder chat runs on `claude-haiku-4-5-20251001`, and owners keep a single thread going for as long as they have the animal. The developer assumes she must move to an Opus model before the API will shorten old history on its own.

Her current model already qualifies. Threshold compaction, the beta Messages API feature that summarizes older context at a token threshold, supports these Haiku, Fable and Mythos models:

- Haiku: `claude-haiku-4-5-20251001`, `claude-haiku-5-5`
- Fable: `claude-fable-5`, `claude-fable-5-1`, `claude-fable-5-2`
- Mythos: `claude-mythos-preview`, `claude-mythos-5`, `claude-mythos-5-1`, `claude-mythos-5-2`

She enables it by sending the beta header `compact-2026-01-12` and adding `{"type": "compact_20260112"}` to `context_management.edits`. Because `max_tokens` also caps the summary, a very low limit can leave it cut off or missing without any error.